**Which HTTP method edits an organization webhook endpoint?**

Renaming an endpoint, or changing its `url`, `description`, `enabled_events`, or `state`, takes a `POST` to `/v1/organizations/webhooks/{webhook_endpoint_id}`. On that same path, `GET` returns the one endpoint and `DELETE` removes it. Without an ID, a `POST` to `/v1/organizations/webhooks` creates a new endpoint, while a `GET` lists those your organization has. These are Admin API requests for organization webhooks, a beta feature of the Claude API that uses the `webhooks-2026-10-07` beta header.